If an identity provider signs its JWTs with an HMAC algorithm (`HS256`, `HS384` or `HS512`), or marks them with `none`, `auth.claude.com` will refuse them as client assertions in the Claude Platform OAuth beta. The provider has to use `RS256`, `RS384`, `RS512`, `ES256`, `ES384`, `ES512`, `PS256`, `PS384` or `PS512`. No algorithm outside those nine is accepted, and the set matches the one allowed for Workload Identity Federation.